`unset ANTHROPIC_API_KEY` is a required step before the `ant` CLI or an Anthropic SDK sends Admin API requests for customer-owned storage on Google Cloud Storage (Enterprise Frontier Safeguards, beta, on Claude Platform). Those requests need an access token with the `org:admin` scope, which you put in `ANTHROPIC_AUTH_TOKEN`. If `ANTHROPIC_API_KEY` is set as well, the CLI and the SDKs send the API key, not the token.

```bash
unset ANTHROPIC_API_KEY
```

The rule is the same in the Python, TypeScript, C#, Go, Java, PHP, Ruby and Rust SDKs.